Bees, hive weights and inspection notes are what a beekeeping logbook app deals in, and its weekly summaries come from `claude-opus-4-8` on the Claude API. The developer wants the newer model and plans to edit one string and ship.

The string to send for Claude Opus 5.6 on the Claude API is:

```text
claude-opus-5-6
```

It takes the place of whichever ID the code used before, such as `claude-opus-5-5`, `claude-opus-5`, `claude-opus-4-8`, `claude-opus-4-7`, `claude-opus-4-6`, `claude-opus-4-5`, `claude-opus-4-1`, `claude-sonnet-5`, `claude-sonnet-5-5` or `claude-sonnet-5-6`.

The edit is necessary but may not be sufficient. A Messages API request that succeeds on the current model can return a 400 error on Claude Opus 5.6 when only the ID has changed. The developer should go through the migration checklist for Claude Opus 4.8 and run the summary requests against the new model before releasing.